**Worked example: planning a path through a Claude Academy course**

Priya wants to build an assistant on the Claude API that answers questions from her team's handbook. She opens the Claude Academy course "Building with the Claude API" and scans its modules: accessing Claude with the API, prompt evaluation, prompt engineering techniques, tool use with Claude, RAG and agentic search, features of Claude, the Model Context Protocol (MCP), Anthropic apps (Claude Code and computer use), and agents and workflows.

Retrieval is her central problem, so she marks "RAG and Agentic Search". That module introduces retrieval augmented generation (RAG) and teaches text chunking strategies and text embeddings before laying out the full RAG flow and implementing it. BM25 lexical search and a multi-index RAG pipeline close the module.

Her prompt also needs work. From "Prompt engineering techniques" she plans to learn how to be clear and direct, be specific, structure a prompt with XML tags and provide examples. To check whether her edits help, she adds "Prompt evaluation", which shows a typical eval workflow, how to generate test datasets, how to run the eval, and how to grade with a model or with code.

Priya also expects to work with MCP, so the "Model Context Protocol" module goes last on her list. There she will find lessons on MCP clients, defining tools with MCP, the server inspector and implementing a client, followed by defining and accessing resources, defining prompts and using prompts in the client.